`.claude/commands/notebook-review.md` is a file in Anthropic's GitHub repository anthropics/claude-cookbooks that defines a command for Claude. Its frontmatter, the block of settings between `---` lines at the top of the file, carries this description:

```yaml
description: Comprehensive review of Jupyter notebooks and Python scripts
```

The body of the file directs Claude to review the specified Jupyter notebooks and Python scripts, and it says to do so using the Notebook review skill.